**Q: Say I've already looked at a couple of flagged items on my payroll sheet and decided to leave them alone. I'd guess Claude's payroll-prep skill drops them from the final confirmation, since I've dealt with them?**

No, the count stays in. The payroll-prep skill in Anthropic's Small Business plugin recognizes that flags still open at the approval stage mean the owner chose to leave them, and it tells Claude to state the count in the approval question anyway. The sample question includes "with 2 flags still open. Stage it?" The skill's reason is timing: the approval question is the owner's last chance to change their mind before the sheet becomes a paycheck.